**I told `/claude-api latency-optimize` to "make it faster" and it edited files without checking with me, yet it left one paid option unapplied. Inconsistent?**

Both behaviors follow the rules. "Make it faster", in whatever words, is a request for changes, so after profiling your Claude API code it makes them instead of asking whether to. The edits stay uncommitted, one change at a time or each as its own patch, so each can be reverted alone. Spending is a separate decision. A change that costs money, such as fast mode, is proposed with its price and isn't written in until you choose a cost limit that covers it. Committing and billed timing runs also need their own yes, and every edit remains a proposal until measured.